`cache_control` on Claude's `computer_toolset_20260801` toolset sets a prompt caching breakpoint at the toolset definition. Within that definition it goes on the entry only:

```json
{
  "type": "computer_toolset_20260801",
  "cache_control": { "type": "ephemeral" }
}
```

A separate rule applies to batch actions, where Claude issues several computer use calls in one turn. A breakpoint placed on any `tool_use` or `tool_result` block in such a batch takes effect at the end of that batch.